"We don't use Okta, so I guess this is out," Dana wrote to her team after skimming the AWS example deployment of Claude apps gateway. Her university's research computing group signs staff in through a different company login system, and she wanted researchers to use those same accounts for Claude Code.

Her group can still use the gateway. Okta appears in the AWS example only as the sample identity provider (IdP), the service that verifies who is signing in. Claude apps gateway works with any IdP that is compliant with OpenID Connect (OIDC). Dana's real question is therefore whether her login system is OIDC compliant. If it is, she can follow the example with her own IdP in Okta's place and look up the per-IdP details in the gateway's identity provider setup guidance.